A security team asking for a hard limit on Claude in Slack has five enforced options in Claude Tag: cap new work with the spend limit, restrict users through `Who can tag Claude`, block a connector for the organization, turn off `Enable Claude Tag`, or, on an Enterprise plan, turn off a workspace's or channel's enable switch. Making Claude Tag mention-only across the whole organization isn't available as a setting. The team also shouldn't count muting commands or `How Claude participates` as enforcement, since Claude Tag treats those as guidance.